# Briefing: the Docusign plugin in the Claude marketplace

Docusign has a plugin in the Claude marketplace, listed at claude.com/marketplace/plugins/docusign. Its tagline reads "Intelligent, secure contract management by Docusign", and a user adds it through the listing's "Add to Claude" button.

**Stated purpose.** The listing presents the plugin as a way to simplify contract management with intelligent automation powered by Docusign. It says the plugin goes "beyond simple execution to make complex agreement workflows effortless."

**Stated capabilities.** According to the listing, a user can work in natural language to do three things:

1. Connect with their agreement data.
2. Instantly surface insights, with renewal dates and key obligations given as the examples.
3. Create automated workflows, which the listing says keep a business "moving faster and with less friction."

**Scope of the tools.** The plugin's listing names 24 tools. Judged by their names, they cover users and accounts, envelopes, templates, recipients, reminders, agreements and workflows. The list opens with `getUserInfo` and closes with `getWorkflowInstancesList`.

**How to read these points.** The descriptions of purpose and capability are the listing's own wording about the plugin. The tools appear there as a list of names, so the subject areas above come from the words in those names.